Ingrid uses Claude Code through Bedrock. After updating, she returns from a meeting and finds a summary of her session that she never saw before, and she would rather not have it.

That summary is session recap, a Claude Code feature that provides context when a user returns to a session. Version 2.1.110, released April 15, 2026, enabled it for users with telemetry disabled, a group that covered Bedrock, Vertex, Foundry, and anyone using `DISABLE_TELEMETRY`. In version 2.1.108, released April 14, 2026, such users had to force it with `CLAUDE_CODE_ENABLE_AWAY_SUMMARY`.

Ingrid had two ways to opt out. She could turn it off in `/config`, or set the environment variable to zero:

```bash
export CLAUDE_CODE_ENABLE_AWAY_SUMMARY=0
```